After chatting with Claude Haiku 4.5 in one of the Claude apps or on claude.ai, a developer may be curious about the prompt the model was running with. There is no need to guess, because Anthropic makes the wording available to read. It is the model's system prompt for those products, and it can be found in the system prompts release notes at https://platform.claude.com/docs/en/release-notes/system-prompts/overview#claude-haiku-4-5.